**Running a Skill script through bash**

Bash execution lets Claude run a utility script from an Agent Skill without loading the script's full contents into its context. Consider this command from a PDF form Skill:

```bash
python scripts/validate_boxes.py fields.json
```

The script checks for overlapping bounding boxes and returns "OK" or lists conflicts. That returned text is what consumes tokens. The code inside `validate_boxes.py` does not, when the script is only executed.